**40 GB of GPU memory, 100 GB of disk**

A single modern data-centre GPU with 40 GB of memory or more is the main hardware figure for a first attempt at computational binder design with Claude Code. Around that card, the machine should offer roughly 8 to 24 CPU cores and 100 GB of storage for weights and intermediate files, and it must run Claude Code itself. A card with less memory still works if batches are made smaller, at the cost of a longer run. These figures come from the Binder Gauntlet guide in `anthropics/life-sciences`.